**Q: I figure I'll need to paste Salesforce record IDs into the chat so Claude knows which event I mean in Blackthorn Forge MCP. True? And what stops an accidental delete?**

You won't need the IDs. According to Blackthorn, the Blackthorn Forge MCP server resolves event names to Salesforce IDs for you. It never asks for a raw record ID, and it never echoes internal field names into chat, so you refer to an event by its name. On accidental deletes, Blackthorn says that every write through the server is guarded and that deletes require an explicit confirm flag. These are Blackthorn's statements in its Claude marketplace listing.